With a conference date fixed, an events coordinator needs a registration site live sooner than her team usually manages. Her designer prefers to lay out pages visually, and she would like Claude to take on part of the work in the same site.

Webflow's listing on the Claude Marketplace addresses this under the heading "Launch website experiences faster." It pairs two things. One is Webflow's flexible visual development tools for building, managing, and optimizing web experiences. The other is Webflow's MCP server, the connection that lets Claude work directly in a Webflow site. Faster launches are the listing's own claim, and it rests that claim on having both. In the coordinator's case, the designer would use the visual tools, and Claude would work in the same Webflow site through the MCP server.